`title` and `filename` on activities about an artifact, project document or file do not supply a name in the Claude Compliance API Activity Feed. As of September 24, 2026, each of these fields is always `null`, an empty string, or omitted. The rule reaches backward too: activities recorded before that date behave the same way. A parser should accept all three forms.